**Measuring how quickly a model starts to respond**

In an interactive application built on Claude, responsiveness depends heavily on how long the model takes before its first token is generated. That wait is only part of total latency, but it matters especially when a person is interacting with the application. The evaluation questions in Anthropic's Claude Cookbook guide "Retrieval augmented generation" (July 2, 2024, written for Claude 3-era models) refer to this measurement as TTFT.